Claude Haiku 5.5 has interleaved thinking, meaning reasoning between tool calls, as an available feature in the Messages API. Claude Haiku 4.5 has it only in beta, where it requires the deprecated extended thinking and the `interleaved-thinking-2025-05-14` header. That split between the two Haiku versions is the same on the Claude API, Amazon Bedrock, Amazon Bedrock (bedrock-runtime), Claude Platform on AWS and Claude Models on Google Cloud (Anthropic managed).